An agent-builder tool for florists offers a model dropdown next to a "maximum spend per job" box. Its developer wants the dropdown to list only models that work with that box.

The box maps to session budgets in Claude Managed Agents, hard spend ceilings set at session creation. The feature is in beta, under the beta header `managed-agents-2026-04-01`. The supported models are:

- Fable: `claude-fable-5-2`, `claude-fable-5-1`, `claude-fable-5`
- Mythos: `claude-mythos-5-2`, `claude-mythos-5-1`, `claude-mythos-5`, `claude-mythos-preview`
- Opus: `claude-opus-5-6`, `claude-opus-5-5`, `claude-opus-5`, `claude-opus-4-8`, `claude-opus-4-7`, `claude-opus-4-6`, `claude-opus-4-5-20251101`
- Sonnet: `claude-sonnet-5-6`, `claude-sonnet-5-5`, `claude-sonnet-5`, `claude-sonnet-4-6`
- Haiku: `claude-haiku-5-5`, `claude-haiku-4-5-20251001`

Tokens count toward the cap at each served model's list price, so the dropdown choice affects how far a given amount goes.